**Q: I'm setting up a build machine for the Zoom Video SDK on Linux. I figure I need to install Qt5 from my distro first, right? And what else should the box have?**

A: Skip the distro Qt5. The video-sdk/linux skill in the partner-built Zoom plugin for Claude (anthropics/knowledge-work-plugins) says Qt5 comes bundled with the SDK and that system Qt5 should not be installed. Its other system requirements are an operating system of Ubuntu 20.04+, Debian 11+ or something compatible; an x64 or ARM64 architecture, with x64 recommended; GCC 9+ or Clang 10+ as the compiler; and CMake 3.14 or later.